**Zoom Mail drafts: same scope to create one and to send it?**

They use different scopes. According to the granular OAuth scopes reference in the Zoom plugin from Anthropic's knowledge-work-plugins repository, creating a new draft email uses `email:write:draft`, while sending out a draft uses `email:write:send_draft`.

The remaining Zoom Mail Drafts endpoints have their own scopes. Getting a specified draft uses `email:read:draft`, and listing emails from the draft folder uses `email:read:list_drafts`. Updating a draft uses `email:update:draft`, and deleting one uses `email:delete:draft`. All six scopes are also listed with an `:admin` variant, for example `email:write:send_draft:admin`.